`interimMap` is the `Map` that holds interim captions, meaning results that are still updating, in the Zoom plugin's React `LiveTranscription` example for the Zoom Video SDK for Web. Final captions go elsewhere, into the `transcriptions` state array. The Map's key joins the speaker's `userId` with the payload's `source` value (`'caption'` or `'translation'`), so each speaker and `source` pair has one interim entry.

```typescript
const [transcriptions, setTranscriptions] = useState<TranscriptionEntry[]>([]);
const [interimMap] = useState(new Map<string, TranscriptionEntry>());

// inside the caption handler
const key = `${userId}-${source}`;
```